Before a clinic's office manager goes on leave, she wants an app to switch on her away message, give a colleague access to her Zoom mailbox, and sort incoming mail while she is gone. The contractor building it assumes these settings need a permission separate from sending email.

Zoom's classic mail write scopes already include them. A scope is the OAuth permission an app requests, and the Zoom plugin for Claude (anthropics/knowledge-work-plugins) lists the APIs for each. Beyond emails, drafts and threads, both `mail:write` and `mail:write:admin` cover:

- creating, updating, patching and deleting mailbox labels
- creating and deleting email filters
- granting and revoking delegate access on the mailbox
- updating the mailbox vacation response setting

The away message is the vacation response, the colleague is a delegate, and the sorting uses filters and labels. For her own mailbox, `mail:write` is the matching scope.